`POST https://api.anthropic.com/v1/organizations/external_keys` is the Create External Key endpoint of the Claude API. It creates an external key config, an organization-owned record that identifies a key in a KMS provider such as AWS, and it takes a JSON body. The curl example sets the JSON content type, the API version `2026-10-21` (the `anthropic-version` header is optional), and a Bearer token holding the API key.

```bash
curl https://api.anthropic.com/v1/organizations/external_keys \
    -H 'Content-Type: application/json' \
    -H 'anthropic-version: 2026-10-21' \
    -H "Authorization: Bearer $ANTHROPIC_API_KEY" \
    -d '{
          "provider_config": {
            "kms_arn": "arn:aws:kms:us-east-1:111122223333:key/abcd1234-5678-90ab-cdef-000011112222",
            "type": "aws"
          },
          "user_profile_id": "uprof_01SDCCSbTxrXDpWc1phhtcfK"
        }'
```